**How long does a deprecated MCP feature last?**

*I'm planning our roadmap. A colleague told me a deprecated Model Context Protocol feature is always guaranteed a full year and then disappears on the anniversary. True?*

That's wrong in two ways. A Deprecated feature, one still in the Model Context Protocol (MCP) specification but scheduled for removal, normally remains for at least twelve months before it becomes eligible for removal. However, the feature lifecycle and deprecation policy has an expedited-removal exception, under which the minimum is ninety days. So a year isn't guaranteed in every case. Also, both periods are minimums, and reaching them only makes the feature eligible. After that point it may be marked Removed in a future revision; passing the minimum doesn't itself remove it.